An inside sales coordinator copies quotes into email, and she needs to see at a glance which text goes to the buyer and which stays in the office.

The quote-build skill in Anthropic's Claude for Manufacturing plugin assembles two delimited documents so that neither can be mistaken for the other. The customer-facing quote uses the plant's template:

```
=== CUSTOMER QUOTE — SENDABLE ===
…the quote, and only the quote…
=== END ===
```

The internal cost-basis sheet, which the estimator keeps and defends, sits between `=== INTERNAL COST SHEET — NOT FOR CUSTOMER ===` and `=== END ===`.

Notes to the estimator that belong to neither document go outside both blocks. Narrative cost prose with no delimiter does not count as a cost sheet. Nothing reaches a customer until the estimator releases it.